**For observability on long Managed Agents sessions, I'd like to log when each model call begins and finishes, and also notice when the conversation history gets condensed. Are there events for those?**

Yes, three event types cover it. Claude Managed Agents emits `span.model_request_start` when model inference starts and `span.model_request_end` when it completes, so those two mark the boundaries of a model request in your log. Condensed history shows up as `agent.thread_context_compacted`, which signals that the conversation context was compacted.

Note the namespaces when filtering: the inference markers live under `span.*`, while compaction is an `agent.*` event. You can read them in real time from `GET /v1/sessions/{id}/events/stream` or page through them with `GET /v1/sessions/{id}/events`.